**Message-thread tokens: one use, full conversation**

A message-thread token is the fallback credit token (beta) that a refused Claude request returns when it uses message threads. It permits 1 use. A continue request can't redeem it, so the retry either creates a thread or uses no thread, and it sends the entire conversation along with the `system` and `tools` in effect. A failure, such as a timeout, may use up the token with no notice.